An airline's crew-support agent on `claude-opus-5` is due to gain ten packaged specialties, and the developer must tell her lead how much context they will occupy when most go unused.

If each specialty is an Agent Skill (a directory with a `SKILL.md` file and optional bundled files), the cost splits into three loading levels:

- Level 1, metadata: the `name` and `description` from the YAML frontmatter, always loaded at startup, about 100 tokens per Skill.
- Level 2, instructions: the `SKILL.md` body, loaded when the Skill is triggered, under 5k tokens.
- Level 3+, resources: bundled files, loaded as needed, with no cost until accessed.

Ten idle Skills therefore take roughly 1,000 tokens. A request that triggers one of them adds its instructions, plus any reference file Claude reads and the output of any script it runs. In Managed Agents, the Skills are attached in the agent's `skills` array.